**Moving staff to a different model**

The IT lead at a publishing house wants employees on another Claude model. Many chose their own model long ago, so she drafted an email asking everyone to switch by hand.

The model list does most of that work. Claude Desktop v20.12914.0 (2026-12-31) changed `inferenceModels`, the administrator's list of models in third-party (3P) deployments. Putting another model first replaces most users' earlier picks, also for scheduled tasks set to Default model. Users can pick again afterwards, so the change doesn't lock them in.

Her email should note two exceptions. If the new first entry is a newer model of the same family, it replaces only that family's picks. Projects and Code folders keep a model that was picked for them.